An architect is running two jobs at once, a library renovation and a row of townhouses. He uses the Claude app for both and worries that a ceiling height or material choice from one will surface in a conversation about the other.

The fix is to keep each job in its own project. When someone uses projects in the Claude app with memory enabled, Claude creates a separate memory for each project. Anthropic's own illustration is that product launch planning stays separate from client work, and confidential discussions remain separate from general operations. These boundaries are meant to help people and teams manage complex, concurrent initiatives without mixing unrelated details. Anthropic also describes them as a safety guardrail that keeps sensitive conversations contained. With one project for the library and another for the townhouses, each has its own memory.